**Isn't the Claude Code task list where I see my background shells? Mine never shows them.**

No, those are two different views. The task list in Claude Code is a to-do checklist that Claude writes for itself when it plans work with several steps. Each item carries an indicator telling you whether it is pending, in progress, or complete, so the list tells you how far along the plan is.

Running shells and subagents belong to the background-task view, which is kept apart from the checklist. Open it with this command at the Claude Code prompt:

```
/tasks
```

In short, `Ctrl+T` shows or hides Claude's planning checklist, while `/tasks` lists the shells and subagents that are running.